Keeping hostile instructions away from a Claude Managed Agents agent starts with choosing which GitHub repositories its sessions mount: trusted ones only. Repositories open to outside contributors call for an extra step before mounting, because anyone who can commit can add or change a skill that the platform then loads unreviewed. The place to inspect is `.claude/skills`, the directory that the Managed Agents beta scans for skills as a session starts.